Only two models can advise an executor running on Claude Mythos 5.2: Claude Mythos 5.2 itself and Claude Fable 5.2. Their predecessors, Claude Mythos 5.1 and Claude Fable 5.1, produce a 400 error in that role. A migration of the executor therefore includes a second edit, writing `claude-fable-5-2` or `claude-mythos-5-2` into the `model` field of the advisor tool, a beta feature.